**I haven't got an Anthropic API key yet. I guess that means I can't test my server with the TypeScript MCP tutorial client at all?**

You can test the connection without one. The TypeScript client from the Model Context Protocol (MCP) "Build an MCP client" tutorial connects to the server and lists its tools before it looks for `ANTHROPIC_API_KEY`. Seeing the tool list confirms that the server started and that the client reached it.

What you lose is the chat. When the key is missing, the client prints this and exits without starting the chat loop:

```
No ANTHROPIC_API_KEY found. To query these tools with Claude, set your API key:
  export ANTHROPIC_API_KEY=your-api-key-here
```

Once the key is set, run the client again to send queries to Claude.